Which clouds can we list on the sales sheet? The founder of a construction-scheduling startup puts this to the developer whose agent pulls crane and delivery slots from outside servers.

The agent relies on the MCP connector in Claude Managed Agents, which connects agents to Model Context Protocol (MCP) servers. Four platforms support it: the Claude API, Claude Platform on AWS, Claude Models on Google Cloud (Anthropic managed) and Amazon Bedrock. Its status is beta on every one of them, with the beta header `managed-agents-2026-04-01`, so the sheet should carry that label throughout. The developer also flags that Amazon Bedrock needs its own setup work. There, AgentCore Gateways replace the server URLs that an agent otherwise declares in `mcp_servers`, and the default permission policy differs from the `always_ask` default, which requires user approval before each tool call.